**How to produce a transcript file with the Claude Cookbook's Deepgram notebook (Python)**

These steps cover the transcription half of the Claude Cookbook notebook of April 10, 2024, which transcribes prerecorded audio with Deepgram before asking Claude for interview questions.

1. Sign up for Deepgram and obtain a personal API key. Have ready a URL that points to an audio file hosted on a server.

2. Install the Python packages in a notebook cell:

```python
%pip install requests ffmpeg-python
%pip install deepgram-sdk --upgrade
%pip install requests
%pip install anthropic
```

3. Put the key in `DG_KEY` and the audio address in `AUDIO_FILE_URL`, then build the Deepgram client from the key:

```python
import requests
from deepgram import DeepgramClient, FileSource, PrerecordedOptions

DG_KEY = "your Deepgram API key"
AUDIO_FILE_URL = "URL of your hosted audio file"
TRANSCRIPT_FILE = "transcript.json"

deepgram = DeepgramClient(DG_KEY)
```

4. Download the audio into `buffer_data`, wrap it as the payload, and choose the transcription options. The notebook selects Deepgram's `nova-2` model with `smart_format=True`:

```python
buffer_data = requests.get(AUDIO_FILE_URL, timeout=60).content
payload: FileSource = {"buffer": buffer_data}
options = PrerecordedOptions(model="nova-2", smart_format=True)
response = deepgram.listen.prerecorded.v("1").transcribe_file(payload, options)
```

The full notebook also confirms that the download returned status code 200 before it reads the content.

5. Write Deepgram's response to disk as indented JSON:

```python
with open(TRANSCRIPT_FILE, "w") as transcript_file:
    transcript_file.write(response.to_json(indent=4))
```

6. Look for `transcript.json` in the content directory. It can take a few moments to show up after the cell has finished running, which is normal, so wait briefly before assuming that something failed.